A vendor added to the ledger in error leaves the bookkeeper with cleanup work, so Claude proposes a new record, using the remit-to details on the bill, and asks the owner instead of simply creating it. A phone check comes first: the bank or remit-to details from a vendor's first bill must be confirmed on a number that the owner finds independently, not the one printed on the bill. These steps for vendors with no ledger record are laid out in ap-processor, the accounts-payable skill in Anthropic's Small Business plugin.